**Which identifier to pass when resetting microphone access**

Resetting the macOS microphone permission for Claude Code voice dictation should target only your terminal app, so the `tccutil` command takes that app's bundle ID as its last argument. The right value depends on where Claude Code runs. An iTerm2 user passes `com.googlecode.iterm2`:

```
tccutil reset Microphone com.googlecode.iterm2
```

Someone working in the Terminal app that is built into macOS passes `com.apple.Terminal` instead:

```
tccutil reset Microphone com.apple.Terminal
```